Coming from JavaScript, a new hire on a pet adoption site expects to write a `type` string to pick between alternatives in the agent setup code. The Go editor instead suggests struct fields that all begin with the same two letters.

The Go SDK models a union in Claude Managed Agents params, a value that can take one of several shapes, as a struct with `Of...` fields. The caller picks the wanted variant by setting that field to a pointer. `OfAgentToolset20260401` selects the agent toolset, `OfAuto` the `auto` permission policy (Go SDK 1.72.0 or later), `OfWebFetch` and `OfWebSearch` the per-tool configs, and `OfEnabled` a session's async tools. A versioned agent reference follows the same shape:

```go
anthropic.BetaSessionNewParamsAgentUnion{
    OfBetaManagedAgentsAgent: &anthropic.BetaManagedAgentsAgentParams{
        ID:      agent.ID,
        Version: anthropic.Int(agent.Version),
    },
}
```

Go SDK 2.16.0 and earlier call that field `OfBetaManagedAgentsAgents`.